An event-ticketing company's Go backend assumes its agent is stuck when thirty seconds pass without output, and pages someone. Often the agent isn't stuck at all: it has stopped before a tool call and wants a yes or no.

Claude Managed Agents marks that state on the streamed event, so no timer is needed. In the Anthropic Go SDK, compare the `EvaluatedPermission` field of the value from `stream.Current()` with the `Ask` constant:

```go
// stream comes from client.Beta.Sessions.Events.StreamEvents
for stream.Next() {
    current := stream.Current()
    if current.EvaluatedPermission == anthropic.BetaManagedAgentsAgentEvaluatedPermissionAsk {
        // this tool call is waiting for your decision
    }
}
```

Two cases produce the pause: `always_ask`, and `auto` when no determination was made. A backend using `auto` therefore still needs this branch. Inside it, the code answers by sending a tool confirmation with `client.Beta.Sessions.Events.Send`.